**Q: I switched branches in the Code tab of Claude Desktop and clicked Discard without thinking. I had a couple of brand-new files in there. Are they gone forever?**

Look in the Trash first. Claude Desktop v18.57950.1 (2026-12-08) changed Discard, when you switch branches in Code, to move new files to the Trash instead of deleting them. If you were on a version with that change, your new files should be there.

Before that change, Discard deleted new files. The release note covered new files specifically, so don't count on it for edits that you made to existing files.